A dental-supply distributor is handing order cleanup to a Claude agent, and its Rust developer has started drafting a small wrapper whose only purpose is to stamp a beta header on each outgoing request. For Claude Managed Agents, the beta feature on Claude Platform that provides agents, environments and sessions, the wrapper has no work to do. In the Rust `anthropic` crate, each Managed Agents method hangs off `client.beta()`, where `client` is the SDK client, and those methods add their beta header themselves.

```rust
use anthropic::types::beta::environments::{
    BetaCloudConfigParams, BetaLimitedNetworkParams, EnvironmentCreateParams,
};

let params = EnvironmentCreateParams::new("orders-env")
    .config(BetaCloudConfigParams::new().networking(BetaLimitedNetworkParams::new()));
let environment_id = client.beta().environments().create(params).await?.id;
```

No header appears in that code. The same holds for `client.beta().agents()`, `client.beta().sessions()` and `client.beta().vaults()`, so the developer can delete the wrapper and call them directly.